**Q: I'd like to show "Connected to Acme's Claude organization" on my settings screen. Which field of the Linked billing token response has the organization?**

None of them. The code exchange in Claude Platform's Linked billing (beta) doesn't tell you which organization the customer picked. It does return these values:

- `connection_id` identifies the connection. Save it on the customer's record so that your back end can end the connection later.
- `access_token` is the customer's own token. Keep it as a secret.
- `refresh_token` gets new access tokens and appears only if you requested the `offline_access` scope. Keep it as a secret too.

Your screen can report that the customer is linked, but the organization's name can't come from this response.